Each time a department director asks an AI assistant for a memo, he has to explain his writing style and how he weighs decisions all over again. Daniel Jacobson, Director of Product Management for Developer Products at HubSpot, removed that step in Claude Cowork. Most of his first-draft work there is strategy memos and decision docs. He usually supplies a short brief plus pointers, such as a Slack thread or a meeting transcript. He also wrote a memo-writer skill that captures his voice and decision frameworks, so he does not have to re-prompt them every time. Jacobson added that Cowork pulls in context from connectors that he did not have to paste in.